**Q: Can someone outline the structure of AI Fluency for Scientists on Claude Academy?**

A: The beta course has six sections:

1. **Lay the groundwork:** plan how you will collaborate with AI and set rules for what data you share.
2. **Give AI the context and goals it needs:** make Claude aware of your research, methods and goals.
3. **Build good habits for working with AI:** learn seven habits that apply to any AI tool.
4. **Learn to work agentically:** hand over a whole workflow and judge whether to trust the result.
5. **Find the edge of Claude's evolving capabilities:** see first-hand how far AI can go today.
6. **Set benchmarks for the progress that matters to you:** build your own test for new models.